Platform support for self-hosted sandboxes in Claude Managed Agents spans three offerings, each at beta status: the Claude API, Claude Platform on AWS, and Claude Models on Google Cloud (Anthropic managed). The Google Cloud offering comes with an extra condition. There you write the worker yourself, meaning the process that claims work items for your environment, and your worker calls the Environments Work endpoints.